An online pottery shop uses Claude to choose a shipping box for each order. The choice is usually simple, so the developer adds a token allowance for reasoning to the request. The Claude API rejects it with a 400 `invalid_request_error`:

```text
thinking.adaptive.budget_tokens: Extra inputs are not permitted
```

The request uses adaptive thinking, in which Claude skips thinking on requests that it can answer directly. Adaptive thinking takes no token budget, so `budget_tokens` counts as an extra input whatever number it holds.

Effort is the control to use. Remove `budget_tokens` from the `thinking` field and set effort: lower it if box selection doesn't need much reasoning, and raise it if awkward orders need more. To see the result, compare `usage.output_tokens_details.thinking_tokens` before and after the change. No effort level guarantees that a response contains a thinking block.